**Q: Method, path, headers for a Claude Messages call with a bearer token? No SDK involved.**

For the Claude API over raw HTTP, with a Developer API key sent as a bearer credential:

```http
POST /v1/messages
Authorization: Bearer YOUR_API_KEY
anthropic-version: 2026-10-21
content-type: application/json
```

Replace `YOUR_API_KEY` with the key you created in the Claude Console, keeping the word `Bearer` in front of it. The other two headers are `anthropic-version`, set to `2026-10-21`, and `content-type`, set to `application/json`.

Leave out the legacy `x-api-key` header when you use `Authorization`, since a request should send only one of them. If your key is scoped to the organization rather than to a single workspace, the request also has to name a workspace in the `anthropic-workspace-id` header.